**Which variables Claude Code strips from a `headersHelper`**

`headersHelper` is the command that generates headers for a Model Context Protocol (MCP) server in Claude Code. For a helper supplied by a repository or plugin, Claude Code removes every environment variable whose name looks like a credential, such as a name containing `TOKEN`, `SECRET`, `PASSWORD`, `KEY`, or `AUTH` in either letter case. `ANTHROPIC_API_KEY` and `MY_REGISTRY_TOKEN` both go. Git's `GIT_CONFIG_KEY_<n>` variables are the exception and remain. A fixed list of credential variables with other names, such as `ANTHROPIC_CUSTOM_HEADERS`, is removed as well.